**Structured outputs versus strict tool use on the Claude API**

Structured outputs and strict tool use both involve a schema, but they act on different things. Structured outputs, configured in `output_config.format`, gets a response that follows the JSON schema you send, with the caveat that the JSON can be missing or incomplete when `stop_reason` is anything other than `end_turn`. Strict tool use, turned on with `"strict": true` in a tool definition, concerns tool calls: each completed call matches that tool's `input_schema`, the JSON Schema object that describes its parameters.